A successful inference response doesn't prove that the user profile ID on the request still exists. On Claude Platform there is a window of up to roughly 10 minutes after removal during which such requests can go through. The `400` rejections start after that, on platforms that check the ID with each request. The user profile endpoints, meanwhile, answer `404` for the ID. Every platform has the same rule: drop the ID from the end customer's requests. This is the behavior that follows `DELETE /v1/user_profiles/{id}`.